**Outbound rules to check before building Claude Managed Agents locally**

If outbound traffic from your Docker host is filtered, confirm that GitHub releases, Docker Hub and the Alpine package repositories are reachable. Those are the sources that get pulled from when the self-hosted Claude Managed Agents Compose stack is built for the first time. Network access on first start is one of the stack's prerequisites for this reason.